**I have a file ID from the Claude API. How do I look up info about that one file?**

Call the Get File Metadata endpoint, which belongs to the Claude API's Files API. It is an HTTP GET request to `/v1/files/{file_id}`, where `{file_id}` is replaced by the ID you have. The call is scoped to a single file and answers with that file's metadata, meaning descriptive details such as its name, MIME type and size in bytes.

```
GET /v1/files/{file_id}
```

Against the main Claude API host, the full URL looks like `https://api.anthropic.com/v1/files/$FILE_ID`, with `$FILE_ID` holding your file's ID. A successful request comes back with status 200 and a JSON `FileMetadata` object describing the file.